Before an MCP server asks a user for information through a client, it needs to know that the client can handle such requests. Under the 2026-07-28 Model Context Protocol specification, the client signals this on every request it sends, inside the `_meta` object under the key `io.modelcontextprotocol/clientCapabilities`. The required entry there is the `elicitation` capability, shown here with both `form` and `url` modes:

```json
{"_meta": {"io.modelcontextprotocol/clientCapabilities": {"elicitation": {"form": {}, "url": {}}}}}
```